Users of Claude Desktop on third-party (3P) may see a model they picked earlier get replaced a single time after an administrator edits the configuration. That can follow from a change to `defaultModel`, the key that names the default model in version 20.24353.0 or later. Two products fall outside this setting: Claude Code in a terminal and the Claude add-in for Microsoft 365 aren't governed by `defaultModel`.